**Seeing which domains gained or lost Microsoft sign-in**

Microsoft sign-in is enabled for a list of a parent organization's verified email domains, and edits to that list are logged by Anthropic's Compliance API. The log gives the domains as they stood immediately before the edit in `previous_value` and immediately after it in `current_value`, so comparing the two string arrays shows what was added or removed. Either array is optional. In `GET /v1/compliance/activities`, this appears within a `parent_organization_settings_updated` activity as an `updates` entry of type `microsoft_login_domains`.